**Q: I'm on the IT side and finance asked me to help with SOX. What does the sox-testing skill in Anthropic's finance plugin test for systems?**

Your part falls under ITGC, short for IT general controls, which the skill describes as covering access, change management and operations. The ITGC template in the finance plugin's sox-testing skill, from the knowledge-work-plugins GitHub repository, has five steps:

1. Test user access provisioning and de-provisioning.
2. Verify privileged access reviews.
3. Test change management approval and testing.
4. Verify batch job monitoring and exception handling.
5. Test backup and recovery procedures.

You select this area with the `itgc` argument, for example `/sox itgc 2024`.